**Resubmit for review** is a control on the **Review** tab of a plugin's page in the developer portal for Anthropic's directory (claude.ai/directory/manage). It appears only when the plugin submission has been rejected, so it is a quick way to tell a rejection from a version that merely failed its checks. A rejected submission also says that the version was not approved. A rejection has two possible causes: an Anthropic reviewer decided against the submission, or the directory's security scan failed on a plugin that has never been published.